# Three ways to run a Claude commerce agent: a comparison

Anthropic's `anthropics/commerce-agents` repository defines a shopping agent for customers and a merchant agent for staff, and each runs on three paths.

| | Messages API | Agent SDK | Managed Agents |
|---|---|---|---|
| Role | The reference loop | The SDK runs the loop | A hosted agent |
| What it reuses | The example verticals are host applications around it | The same prompt, skills and tools | The same skills and contracts, calling your MCP server |
| After the turn | Memory extraction | Nothing runs | No memory extraction |

**Messages API.** The host builds the agent and consumes its event stream:

```python
from pathlib import Path

from shopping_agent import ShoppingAgentConfig
from shopping_agent_runtime import ShoppingAgent

agent = ShoppingAgent(backend=your_backend, skills_dir=Path("shopping-agent/skills"),
                      config=ShoppingAgentConfig(brand_name="Your Store"))
async for event in agent.stream_turn(messages, session, state):
    ...
await agent.update_memory(messages, session)
```

The stream carries `text_delta`, `tool_call`, `ui`, `cart_update` and `turn_complete`, and the merchant side has `change_update` in place of `cart_update`. Only this path offers `update_memory`. The example hosts read the session id from an `X-Session-Id` header.

**Agent SDK.** The first command runs one shopping prompt. The second opens a merchant console that approves staged changes with y/N.

```bash
python shopping-agent/runtime-agent-sdk/main.py --once "a two-person tent under $250"
python merchant-agent/runtime-agent-sdk/main.py
```

**Managed Agents.** The script takes the agent's directory, or the `merchant-agent/...` equivalent, and `--live` makes it deploy.

```bash
scripts/deploy_managed_agent.sh shopping-agent/managed-agents/shopping-agent
```

**What holds everywhere.** Fencing, provenance gates, caps, memory validation and the merchant approval gate execute inside the tool call, so all three paths enforce them. The analysis budgets and memory extraction are runtime features. `docs/safety.md` gives each rule's module and paths and what a deployment adds first. The examples come without authentication, and the MCP servers bind to loopback.